A creator passed her real selfie and two product photos, labeled everything properly, and still got a glossy picture that looked machine-made instead of her own photo with the product added. Her prompt began, "Compose a vertical 9:16 frame..."

That opening is the likely cause. The QuickDesign skill in the anthropics/claude-plugins-community repository says compose-style verbs trigger fresh-frame regeneration in nano-banana-2: even with multiple reference images, the model regenerates a fresh AI-looking image instead of editing the avatar, the person's photo passed as `@Image1`.

For UGC (user-generated-content style) ads, the skill advises edit-style verbs:

```
Edit @Image1: add ...
```

She keeps the same `--reference-image` flags, so the selfie stays `@Image1` and the product photos stay `@Image2` and `@Image3`, and rewrites only the start of the prompt. The vertical shape can be set with the `--aspect-ratio 9:16` option.